A verifier that discards its checkpoints (the signed commitments to the log's entries) has no old state to compare against, because historical checkpoints of the beta Access Transparency transparency log are never available from the Compliance API. Save what you receive. On the next run, read the tree size out of the saved checkpoint and ask whether the newest published one extends it. The request for that proof is `GET /v1/compliance/transparency_log/consistency?from={size}`, with the saved tree size as `from`.